**Keeping the plugin and no-plugin scores comparable**

A check that a plugin's skill was invoked is impossible to pass when the plugin isn't loaded. If Claude Code counted it, the no-plugin score would sink toward zero and `Δ`, the gap between the scores with and without the plugin, would look larger than it is. In a two-arm run, `claude plugin eval` therefore drops such graders from both scores and shows their pass or fail outcome only for the runs with the plugin. These graders are reported with `scored: false`.